**A skill from MCP server A tells the model to read a file on server B. Should my host just follow along?**

Not without asking the user. Hosts using the MCP Skills extension (`io.modelcontextprotocol/skills`) MUST tag loaded skill content with its originating server and bind resource reads to that server. The binding uses a host-assigned label, so your host is the one that labels the server.

A read that goes to a different server is a cross-server read, and it requires explicit per-call approval naming both servers. In your case the approval has to identify server A and server B. Because it is per call, approving one read from server B doesn't cover the next one, which needs an approval of its own.